**Rust, `anthropic` crate: what do I need for organization admin calls, and how do I get past the first batch of users?**

Turn on the `admin` feature first. It enables the Admin API, Anthropic's API for managing an organization's members, workspaces and API keys:

```
cargo add anthropic --features admin
```

Listing members is then `client.beta().organization().users().list(UserListParams::new().limit(10))`. What you put after that call decides how much you receive. Applying `.await` gives back just one page of results, which explains seeing only a first batch. To walk every page, call `.auto_pager()` on the list call instead, and the SDK fetches the later pages for you. Code that treats the awaited result as the whole membership will miss people whenever the list runs past one page.